**A week of minute-level Claude Enterprise data now takes seven calls**

One request to the legacy `usage_report` or `cost_report` could cover a week in `1m` buckets, since those endpoints allow up to 31 days. After a move to the beta Usage and Cost Analytics API, `1m` buckets span no more than 24 hours per request, so the week is fetched a day at a time. Each call must also state `ending_at`, which is mandatory once `time_bucket_width` is set. The earliest date, the 456-day lookback and the 31-day span do not change.